Four ways of using Claude lie outside the Claude Platform IP allowlist, the beta feature that accepts covered requests only from an organization's trusted IP ranges:

* Claude in Amazon Bedrock
* Claude Platform on AWS
* Claude Models on Google Cloud
* Claude in Microsoft Foundry

The allowlist doesn't apply to any of them, so turning it on in the Claude Console gives traffic on these platforms no protection.